Seeing a **Beta token**, or the text "Use connect tokens for this tunnel", on a Claude Enterprise MCP tunnel's page in **Organization settings > Tunnels** doesn't settle its path. If the chart is a `3.0.0-alpha` release, the alpha release upgrade applies. If the tunnel came from alpha and now runs 3.0.0 or later, it takes the same route as a tunnel showing **Connect tokens** with neither a **Beta** badge nor a **Beta token**. Both token cases start with the research preview checks. That shared route is "Upgrade to a new release".